# Decision guide: delivering Claude Code managed settings

Managed settings are the organization policy that Claude Code reads on every machine, including the plugin keys `extraKnownMarketplaces` and `enabledPlugins`. Three mechanisms can carry them.

| Mechanism | How the settings are stored |
| :- | :- |
| Server-managed settings | JSON entered on claude.ai at **Organization settings > Claude Code > Managed settings** (claude.ai/admin-settings/claude-code) |
| MDM policy | On macOS, a plist whose top-level keys are the settings keys; on Windows, the entire JSON document as a string in a registry value |
| Managed settings file | `managed-settings.json` at the platform's system path, with optional extra files in the `managed-settings.d/` drop-in directory next to it |

**Question 1: Do you have a Claude for Teams or Enterprise organization on claude.ai?** If not, use an MDM policy or the managed settings file.

**Question 2: Are all of your devices under MDM (mobile device management)?** If they are, use an MDM policy or the file. If some are not, and the answer to question 1 was yes, choose server-managed settings. The person who edits them must hold an Owner role in the Claude organization.

**Question 3: Are you deploying more than one mechanism?** By default, Claude Code takes most keys from a single managed source and picks that source by rank. Server-managed settings rank highest, MDM policies come second, and the managed settings file comes last. A session can run without your server-managed settings, so put the plugin keys in each source that you deploy instead of relying on the highest-ranked one alone.